A small agency's operations manager, Tomás, wants Claude to look up Vercel deployments for the whole staff. His first idea is to have the senior developer lend her Vercel login, and she is reluctant to hand over something tied to her name.

She doesn't need to. With the Vercel connector in Claude Tag, Claude connects to Vercel with its own credential, not a person's. Tomás creates an access token in Vercel from a dedicated team member seat and scopes it to the team instead of a personal account. He then opens Organization settings > Claude Tag > Claude's connectors, clicks Add, selects Vercel, and enters that token in the field labeled "Claude's access token". When Claude checks deployment status or logs in a channel where the connector is on, it uses that credential of its own.